Handing a Claude Code session's work to a project you already have doesn't require writing the handoff yourself. A message goes out in your name, telling Claude in the project to read the session and resume from the point it reached, while the session itself is left untouched in your list. This happens when you open **Continue in project** on a session you began and select the existing project from the submenu. Projects are a public beta feature, and Team and Enterprise accounts don't get that option.